**`sandbox.autoAllowBashIfSandboxed` and auto-allow**

`sandbox.autoAllowBashIfSandboxed` decides how Claude Code approves commands that run under Bash sandboxing. At `false`, sandboxed commands follow permission rules and the permission mode. At `true`, the key turns on auto-allow, which approves most sandboxed Bash commands with no prompt. This policy fragment keeps auto-allow off:

```json
{
  "sandbox": {
    "enabled": true,
    "autoAllowBashIfSandboxed": false
  }
}
```